**Nobody owns some of our old services. I assume those are probably behind on patches and should just be shut off if unused?**

That assumption agrees with Anthropic's guidance "Preparing your security program for AI-accelerated offense," which recommends decommissioning unused systems because legacy services with no clear owner are typically also unpatched. For the services you keep, it advises minimizing what each one exposes in two ways. Set network ingress to default-deny, so that inbound traffic is refused unless it is explicitly allowed, and limit the API surface area to what is actually required. Both steps follow from Anthropic's principle that the smaller the exposed surface, the less there is to attack.